Marisol runs marketing for a regional furniture retailer. Her ads run on Google, Meta and TikTok, her site numbers sit in GA4, and her product feed lives in Merchant Center. She wants to ask questions about all of it in one conversation with Claude instead of opening five dashboards.

PaidSync, a plugin in the Claude marketplace made by the company PaidSync, covers that set. It connects Claude to the user's own Google Ads, Meta, LinkedIn, TikTok, Microsoft Advertising and other ad accounts. Beyond ad platforms, it also reaches GA4, Tag Manager, Search Console and Merchant Center. The accounts involved are Marisol's own. To set it up, she opens the PaidSync page in the Claude marketplace and chooses "Add to Claude."